Browsing the test folders for his meal-planning instructions, a dietitian wants to tell at a glance what each trial checked. He has also reworded two of the trial requests for the next round.

The skill-creator skill (anthropics/claude-plugins-official) has Claude write an `eval_metadata.json` for each test case, or eval:

```json
{
  "eval_id": 0,
  "eval_name": "descriptive-name-here",
  "prompt": "The user's task prompt",
  "assertions": []
}
```

The `assertions` list, which holds the checks on the output, can be empty at first. Each eval gets a descriptive name based on what it tests, not just "eval-0", and the same name is used for the directory.

His reworded requests matter too. If an iteration uses new or modified eval prompts, Claude is told to create these files for each new eval directory and not to assume that they carry over from previous iterations.